Tomás, a mobile developer, has a habit of watching long builds and typing "it finished, carry on" the moment they complete. He wants Claude to keep splitting a huge file into smaller modules while a build runs in the background, and he would rather go to lunch than stand guard.

Claude Code's `/goal` command makes the habit unnecessary. The command sets a completion condition, and Claude keeps working toward it without a prompt for each step. When background work finishes during an active goal, Claude Code hands the result to Claude as a new turn. Background work here means either a subagent or a background shell command. Tomás sends nothing: the build's result arrives as the next turn, Claude picks up from there, and the condition is evaluated at the end of the next turn that finishes with no background work still running.